**I'd rather not hand-edit forty files for the Claude Haiku 5.5 upgrade. Can Claude do it, ideally with a dry run first?**

Yes, there is a prompt for each step. For the dry run, ask Claude to report what would break while leaving your code untouched:

```text
/claude-api list what breaks moving to claude-haiku-5-5. Don’t edit code.
```

Once you've read the findings, this prompt has Claude migrate the existing project:

```text
/claude-api migrate this project to claude-haiku-5-5
```

Both begin with `/claude-api` and name the target by its model ID, `claude-haiku-5-5`. One migration item lies outside your code: Priority Tier is not supported on Claude Haiku 5.5, so an organization with a commitment on Claude Haiku 4.5 plans capacity separately.